In `explore`, the interactive TUI of the Anthropic CLI (`ant`), lists and streams ignore three flags: `--transform`, `-r` and `--max-items`. You can land in this view without asking for it. When `--format` is left out at a terminal, list and retrieve commands open it, and so does `stream` in versions before `ant` 2.17.0. Giving a list `--format json` keeps the TUI closed and lets the three flags take effect.

```sh
ant beta:agents list --transform name -r --max-items 5 --format json
```